A shared Kubernetes cluster hosts a dozen services plus an agent that summarizes forum threads written by strangers. One network policy lets every pod on the cluster look up names, and the agent's developer wonders whether something so basic matters.

It does for self-hosted Claude Managed Agents. A lookup carries text chosen by whoever makes it, so code in a sandbox with cluster DNS access can send data out that way. A prompt injection in a thread can make an agent send data to any address that its sandbox reaches.

When `egress.mode` is `closed` or `gateway`, edit each policy that grants cluster DNS to all pods so that it leaves out pods with this label:

```yaml
anthropic.com/role: sandbox
```

The sandbox's startup checks can miss this access. Verify the result with the DNS checks in the release archive's documentation, and rerun them after any policy change.